**Schema sketch: storing workflow run data in SQL**

Suppose an application records Claude Managed Agents (beta) sessions whose agents start dynamic workflow runs. Several column constraints follow directly from the API's behavior.

```sql
CREATE TABLE threads (
  workflow_run_id   TEXT NULL,  -- null unless a run owns the thread
  agent_id          TEXT NULL,  -- absent for inline agents
  agent_version     TEXT NULL,  -- absent for inline agents
  agent_name        TEXT
);
CREATE TABLE run_phases (
  workflow_run_id       TEXT NOT NULL,
  workflow_run_phase_id TEXT NOT NULL,
  name                  TEXT NULL   -- label only, never a key
);
CREATE TABLE run_results (
  workflow_run_id TEXT NOT NULL,
  result_type     TEXT NOT NULL,
  error_type      TEXT NULL,
  error_message   TEXT NULL
);
```

*Threads.* `workflow_run_id` is set on a run's threads and on the `session.thread_created` events announcing them, and is `null` on all other threads and their creation events. Keep it: a run thread using an agent from `workflows.predefined_agents` shows that agent's snapshot in `agent`, exactly as a delegated roster thread does, and no other field separates them. The agent columns are nullable because an agent the workflow defines itself has `type: "inline"` and lacks `id`, `version` and `multiagent`. It shows the workflow-assigned `name`, `description` and `system`, and its other fields describe what it runs with.

*Phases.* Names may repeat, so identify phases by `id`. Avoid a foreign key to the declared `phases` list, which can be empty or miss a phase that starts. Avoid a one-open-phase constraint too. Phases today run singly, in list order, at most once each, but none of that is promised. Pair each `workflow_run.phase_ended` with its start through `phase_started_id`.

*Results.* Fill the error columns from `result.error.type` and `result.error.message` on `workflow_run.status_ended`. They exist only when `result.type` is `"error"`, with no top-level `error` on that event. The message is a short server-written sentence without run content, safe to log.